Priya is writing a terminal chatbot in Rust. Her program already gets a list of tools from a Model Context Protocol (MCP) server, but she cannot pass that list straight into her request to Claude, because the types don't match.

The Rust version of the MCP "Build an MCP client" tutorial handles this with one small function. MCP and the Anthropic Messages API describe a tool with the same information but in different Rust types. `convert_tools` copies each tool's name, description and input schema into a `ToolDefinition`, which serializes to the shape that the Messages API `tools` parameter expects. A tool with no description has that field omitted.

```rust
fn convert_tools(tools: &[McpTool]) -> Vec<ToolDefinition> {
    tools
        .iter()
        .map(|tool| ToolDefinition {
            name: tool.name.to_string(),
            description: tool.description.as_deref().map(str::to_string),
            input_schema: Value::Object(tool.input_schema.as_ref().clone()),
        })
        .collect()
}
```

The function sits outside the `impl MCPClient` block.